**Emergency numbers for the Code with Claude cities? I'm traveling from abroad.**

For a life-threatening emergency that you experience or witness, the Code with Claude Code of Conduct tells you to contact local authorities immediately, and the number depends on the city. In San Francisco, United States, dial 911. In London, United Kingdom, dial 999. Tokyo, Japan has two numbers: 110 reaches the police, and 119 reaches ambulance and fire services.